Checking code, readme and package against the things that WordPress.org reviewers flag is one step in readying a WordPress project for the directory. A Claude marketplace plugin lists a command that performs this audit, prepares either a plugin or a theme for the WordPress.org plugin or theme directory, and follows it through review. That command is submit, part of WP Repo Standard:

```
/wp-repo-standard:submit
```